A message that the connection test cannot run may be a matter of timing in Claude Desktop on 3P with Amazon Bedrock. Under in-app AWS sign-in, and equally in named-profile mode, the app gives this report while the download of its Claude Code runtime is unfinished. After a short wait for the download, go back and click **Test connection** once more.